**I'm looking in `configs/default.json` for my refresh token and token expiry, and neither is there. Wrong place?**

Yes, those values live in the other file. An Anthropic profile separates settings from secrets, and the Claude SDK and `ant` CLI both read profiles.

`<config_dir>/credentials/<profile>.json` is the secret file. It contains the cached `access_token`, its `expires_at`, and a `refresh_token` for interactive sign-in.

`<config_dir>/configs/<profile>.json` is the non-secret file you opened. It holds the `authentication` block, `organization_id`, `workspace_id` and `base_url`.

For your profile, open `credentials/default.json` in the same configuration directory. Each of the two files also has its own top-level `version` field.